A support-tools team depends on a third-party Claude Code plugin for its MCP server. The same plugin bundles code that runs inside Claude Code, and the administrator, Ravi, wants that code switched off without taking the server away.

The bundled code is a mod, loaded from the plugin's hooks module. Ravi's policy mod can drop only that part from its `plugin.register` hook, which runs when another mod is about to load. The event's `e.provides` field lists the plugin's parts by kind, such as `modules`. Passing `next` the event with `provides.modules` emptied loads everything except the hooks module:

```javascript
if (e.provides) return next({ ...e, provides: { ...e.provides, modules: [] } })
```

The field requires Claude Code v2.1.326 or later, which is why the line tests for it first. Ravi's mod should be listed in `prependPlugins` in managed settings.